**When the owner prefers Notion, Canva or a file**

An owner who has asked for Notion or Canva output but hasn't connected that tool still receives the outreach sequence, as an HTML visual artifact, along with an explanation that the missing connection caused the switch. With the connection in place, Notion output is a page at a named destination that overwrites nothing, and Canva output is a fresh, date-named Canva Doc on every run, with tables rendered as lists. DOCX and markdown preferences produce files. Whatever the format, chat carries the recap and the approval question. These rules come from outreach-composer, a skill in Anthropic's small-business plugin.